# Design note: building an agent on Claude Platform under zero data retention

This note compares two ways to build an agent, judged by eligibility for zero data retention (ZDR). ZDR comes as Legacy ZDR and as EFS ZDR (Enterprise Frontier Safeguards, in beta).

**Option A: Claude Managed Agents.** The service spans `/v1/agents`, `/v1/sessions` and `/v1/environments`. Its sessions are stateful resources, and transcripts persist until you delete them. It is not ZDR eligible, with one exception: self-hosted Managed Agents under Legacy ZDR. It is not HIPAA eligible at all, and these rules extend to every Managed Agents sub-feature. Under EFS ZDR, or with Anthropic Human Review off, Anthropic's service runs sessions only in some workspaces.

**Option B: your own agent on the Messages API.** Standard `/v1/messages` calls qualify for ZDR and HIPAA readiness alike, as do fine-grained tool streaming and the 1M token context window. The rest depends on the components added:

| Need | Component | ZDR | HIPAA |
| --- | --- | --- | --- |
| Run commands in your environment | `bash` | Yes | Yes |
| Edit text in your environment | `text_editor` | Yes | Yes |
| Client-side memory, retention under your control | `memory` | Yes | Yes |
| Clear tool use or thinking | context editing with `context_management` | Yes | No |
| Tracing | OpenTelemetry export | Yes | No |

Context edits are applied in real time. For tracing, a span has the same ZDR eligibility as the feature that produces it, so exporting does not make an ineligible feature's spans eligible. SDK spans never route through Anthropic on their way from your environment to your exporter, and the receiving service's retention and access controls apply after delivery. HIPAA organizations can export metadata.